`include_archived` is an optional boolean query parameter on List Agents, the beta Claude Managed Agents endpoint at `GET /anthropic/v1/agents` on Amazon Bedrock. It controls whether archived agents appear in the results. Its default is false, so a request that omits it returns no archived agents. Setting it to true adds them to the list:

```
GET /anthropic/v1/agents?include_archived=true
```